**`--add-dir` with a mapped drive for network-share artifacts on Windows**

Passing a mapped network drive to `--add-dir` when you start Claude Code on Windows lets Claude publish artifacts directly from that share. Map the share to a drive letter first, then launch with the drive. In PowerShell, for example:

```powershell
net use Z: \\server\share
claude --add-dir Z:\
```

Claude can then publish files from `Z:\`. The drive has to be passed at launch; running `/add-dir` in the middle of a session isn't enough.